`WORKFLOW_TOOL`, `REPORT_TOOL` and `BASH_TOOL` are the three tool definitions in Anthropic's orchestration mode example (Python SDK, Claude API, `claude-opus-5-6`). The first two define the custom tools `Workflow`, which fans subtasks out to parallel agents, and `report_findings`, which returns a subagent's results. Each has a `name`, a `description` and an `input_schema`. The third is Anthropic-defined and is declared with only a type and a name:

```python
BASH_TOOL = {"type": "bash_20250124", "name": "bash"}
```

The application itself executes bash calls, locally and with no sandbox.